Managed Agents handles prompt caching without any request from the developer: the feature, which has Beta status on this API, is always on. Each cache entry, meaning a stored prompt prefix that can be reused, gets a 5-minute lifetime by default. Cache reads and cache writes both show up in the session's usage. This differs from Claude's Messages API, where caching requires opting in with `cache_control`.